Marcus, a backend engineer at a logistics firm, has been guessing at library coordinates for a Kotlin chatbot that connects Claude to tool servers, and Gradle keeps failing to resolve them.

The Kotlin client in the Model Context Protocol (MCP) "Build an MCP client" tutorial needs four dependencies, all from `mavenCentral()`: the MCP Kotlin SDK 0.16.0, the Ktor CIO client 3.2.3, the Anthropic Java SDK 2.15.0 and SLF4J Simple 2.0.17. In `build.gradle.kts` they look like this:

```kotlin
val mcpVersion = "0.16.0"
val ktorVersion = "3.2.3"
val anthropicVersion = "2.15.0"
val slf4jVersion = "2.0.17"

repositories {
    mavenCentral()
}

dependencies {
    implementation("io.modelcontextprotocol:kotlin-sdk:$mcpVersion")
    implementation("io.ktor:ktor-client-cio:$ktorVersion")
    implementation("com.anthropic:anthropic-java:$anthropicVersion")
    implementation("org.slf4j:slf4j-simple:$slf4jVersion")
}
```

The Kotlin project calls Claude through the Java artifact `com.anthropic:anthropic-java`. Marcus can check the latest versions on the releases page of the modelcontextprotocol/kotlin-sdk repository on GitHub.